**How to request a review with `/design-critique`**

The design-critique skill in Anthropic's Design plugin (repository anthropics/knowledge-work-plugins) produces structured feedback on a design. These steps follow what the skill asks of the user.

1. **Start the skill.** Type `/design-critique` followed by a Figma URL, a screenshot or a description. Writing "review this design", "critique this mockup" or "what do you think of this screen?" also triggers it, as does sharing a screenshot or Figma link for feedback.

2. **Supply the design.** The skill accepts a Figma URL, a screenshot or a detailed description. It instructs Claude to pull the design from Figma when a Figma URL is given and to read the file when one is referenced. With neither, Claude is told to ask you to describe or share the design.

3. **Give the context.** Say what the design is and who it is for. The skill's tip offers the sentence "This is a checkout flow for a B2B SaaS" as the kind of context that helps make feedback relevant.

4. **Name the stage.** The stage is part of the context, and the options listed are exploration, refinement and final. The skill recommends specifying it because early exploration gets different feedback than final polish.

5. **Add a focus if you want one.** This third input is optional. "Focus on mobile" and "Focus on the onboarding flow" are the skill's examples, and its tips note that a request such as "Just look at the navigation" gives more depth on one area.